Build was the earlier name of what became the standard feature suite for the Claude API. On October 8, 2024, Anthropic deprecated both the Build and Scale plans in favor of that standard suite, along with additional features available through sales. Details were placed in the API pricing information at claude.com/platform/api.